**Q: I'm new to shell scripting. What's a small script for our Macs that shows the running session cost above the Claude Desktop message box, and stays blank if there isn't one?**

This script works on macOS and Linux as the status line program for Claude Desktop on third-party (3P):

```sh
#!/bin/sh
# Prints, for example: Session cost (estimate): $1.24
LC_ALL=C
export LC_ALL
cost=$(sed -n 's/.*"total_cost_usd":\([0-9.]*\).*/\1/p')
[ -n "$cost" ] || exit 0
printf 'Session cost (estimate): $%.2f\n' "$cost"
```

The `sed` command pulls `total_cost_usd`, the session's estimated cost, from the JSON that arrives on standard input. If the value is empty, the script exits without printing, so no line shows. Otherwise `printf` writes the amount with two decimal places.

You need version 4.4212.0 or later, the script's full path in the `command` field of `sessionStatusLine`, and `inferenceModelPricingEnabled` turned on for a cost to be sent.